When one task comes up repeatedly, such as producing an onboarding checklist, its instructions can be saved in Claude and called up by name. Typing a slash and that name in a chat, as in /onboarding, runs them. Claude calls such a saved set of instructions a skill, and each skill covers a single task.